While debugging a greenhouse-monitoring agent, an engineer finds a sensor query with a strange argument. Claude ran several scripts during the conversation, and he can't tell which one issued it. Comparing log timestamps has proved unreliable.

Programmatic tool calling on the Claude API provides an exact link. When Claude runs code in a code execution container (version `code_execution_20260120` or later), the response holds a `server_tool_use` block with the script. Each `tool_use` block produced by that script has a `caller.tool_id` equal to the `id` of the `server_tool_use` block that made the call. With the content blocks as JSON dicts, Python can do the match:

```python
def find_script(blocks, call):
    runs = {b["id"]: b for b in blocks if b["type"] == "server_tool_use"}
    return runs[call["caller"]["tool_id"]]["input"]["code"]
```

A call tagged `srvtoolu_abc123` thus traces back to the run whose `id` is `srvtoolu_abc123`.